**Q: Our team routes Claude Code through an LLM gateway using ANTHROPIC_BASE_URL. I'm getting a 401 API error, and signing in again with /login changes nothing. Is Anthropic rejecting my account?**

The message you are reading comes from your gateway. When `ANTHROPIC_BASE_URL` points Claude Code at an LLM gateway, the text after `401` in the API error is the gateway's message rather than Anthropic's, and `/login` doesn't change it. Fix the credential that the gateway expects instead. If every request still fails with a `401` once the gateway has that credential, check next that the gateway and its upstream accept the tool search fields that Claude Code sends by default.